**Q: Our Claude API bug-report detector sorts messages into "bug" and "not a bug." One accuracy figure hides which kind of mistake it makes. What should we track?**

Because your set contains both positives and negatives, prefer precision, recall and specificity to accuracy alone.

- **Precision:** of the messages flagged as bugs, the share that really are bugs.
- **Recall:** of the real bugs, the share that got flagged.
- **Specificity:** of the non-bugs, the share correctly left unflagged.

Accuracy blends missed bugs and false alarms into one number, so two variants with opposite error patterns can tie. The three metrics separate those errors. This preference holds for classification-style evals whenever both classes are present.